Four administrators share a design agency's Claude organization, and one setting, the one for whether the organization can be found, looks different each time Tomás opens it. He has been asking in the team chat who touched it, without much luck.

That setting is organization discoverability, and the Claude Compliance API activity feed (`GET /v1/compliance/activities`) tracks admin changes to it with three activity types:

- `org_discoverability_enabled`: an admin enabled discoverability.
- `org_discoverability_disabled`: an admin disabled it.
- `org_discoverability_settings_updated`: an admin updated its settings.

Tomás passes these types in the `activity_types[]` query parameter, which cannot be combined with `exclude_activity_types[]`:

```
GET /v1/compliance/activities?activity_types[]=org_discoverability_enabled&activity_types[]=org_discoverability_disabled&activity_types[]=org_discoverability_settings_updated
```

Each result has an `actor` that identifies who made the change. The three objects hold only the common fields (`type`, `actor`, `id`, `created_at`, `organization_id`, `organization_uuid`), so none of them lists old and new values.